**Two questions to ask of any staging step: where and when**

Knowing that a session needs `data.csv` is not enough in a Claude Managed Agents (beta) self-hosted sandbox, where Anthropic mounts nothing and your launch code delivers the file. Check when the copy completes: it should be done before the session's first tool executes. Check where the copy lands as well. A download that goes to some other path, or that is still running as tools start, misses the requirement. The correct location is the sandbox's working directory.